A rumored or announced merger or acquisition, a change in management, a product launch or regulatory decision, a rating upgrade or downgrade by a competing analyst, and macro data or policy shifts that affect the sector are all events a morning note should catch. Claude is told to scan for each of them under the heading News & Events, within Step 1 (Overnight Developments) of the morning-note skill in Anthropic's anthropics/financial-services repository.